Before submitting his Claude Code plugin to Anthropic's directory, Rafael wants the listing to show a logo and links to help pages. So far he has only pasted those links into the plugin's description.

Five fields in `plugin.json` feed the listing. Anthropic's directory reads `icon`, `documentationUrl`, `supportUrl`, `privacyPolicyUrl`, and `termsOfServiceUrl` when the plugin is submitted. `icon` takes the path of an image file inside the plugin, and each of the four URL fields takes an `https://` URL.

```json
{
  "name": "deploy-tools",
  "icon": "./logo.png",
  "documentationUrl": "https://example.com/docs",
  "supportUrl": "https://example.com/support",
  "privacyPolicyUrl": "https://example.com/privacy",
  "termsOfServiceUrl": "https://example.com/terms"
}
```

Claude Code ignores all five at load time, so Rafael shouldn't expect them to change anything when he loads the plugin on his own machine.